# Writing prompts that improve Claude's reasoning

Current Claude models (Claude 4.6 and later, along with Claude Haiku 4.5) can reason in thinking blocks before they reply. Three prompting techniques improve the quality of that reasoning.

**Give general direction.** A developer's first instinct is often to write out a numbered procedure for the model to follow. A short, open instruction such as "think thoroughly" often gets better results than that hand-written plan. The reason is that Claude's own reasoning frequently goes beyond what a human author would have prescribed.

**Demonstrate with worked examples.** Multishot prompting means placing several examples in the prompt. These examples influence more than the final output: they shape how Claude tackles similar problems inside its thinking blocks. Each example should have three parts, namely the problem, the method to apply, and the expected answer.

**Request a self-check.** A closing line that asks Claude to test its result catches errors reliably, and it is especially useful for coding and math. The pattern looks like this, with the bracketed part replaced by concrete criteria for the task:

```text
Before you finish, verify your answer against [test criteria].
```

The third technique has a model-specific exception. Claude Opus 5 verifies its work well without being told to, so verification instructions should be taken out of prompts for that model. Left in place, they can cause over-verification, meaning more checking than the task needs, and the extra checking adds tokens and latency.